`runner.pushMessages()` is the method of the TypeScript SDK's tool runner (beta) that lets your code take over a turn of the Claude API agentic loop, for example to deny a tool call. You inspect the assistant message that the runner yields, then push that message together with your own results:

```typescript
runner.pushMessages(
  { role: "assistant", content: message.content },
  { role: "user", content: toolResults }
);
```

The tool function is stopped only when `toolResults` holds a `tool_result` for every call in the message. Pushing the assistant turn alone leaves the tools to run anyway.